**Q: My agent deletes stale reminders from old turns to save tokens. Claude Sonnet 5.6 now complains about an invalid signature. Related?**

Yes. The 400 `Invalid signature in thinking block ... bound to a different conversation` means edited history was replayed with thinking blocks, and deleting old content is an edit. It applies on every account for Claude Sonnet 5.6, Claude Opus 5.6, Claude Fable 5.2 and Claude Mythos 5.2. It applies under preserved thinking for Claude Opus 5.5, Claude Sonnet 5.5, Claude Haiku 5.5, Claude Fable 5.1 and Claude Mythos 5.1.

The lasting fix is an append-only transcript, where you add messages and never alter earlier ones. In place of edits, use turn-scoped `clear_at` reminders that are never deleted, mid-conversation `role: "system"` or tool-change messages, server-side context editing, and summary-only compaction.